**Python SDK, custom driver for Claude's browser use tool. I assumed every type lives in `anthropic.tools.browser`. Is that right?**

No, the imports for a driver built on the beta browser toolset are spread over three modules. `anthropic.tools.browser` holds the result, state, and context helpers, `anthropic.tools` holds `ToolError`, and `anthropic.types.beta` holds the input types plus the tab entry type:

```python
from anthropic.tools import ToolError
from anthropic.tools.browser import (
    BetaBrowserNavigateResult,
    BetaBrowserState,
    BetaScreenshotResult,
    BetaToolsetCallContext,
    BetaURLContext,
)
from anthropic.types.beta import (
    BetaBrowserLeftClickInput,
    BetaBrowserNavigateInput,
    BetaBrowserScreenshotInput,
    BetaBrowserStateTabEntryParam,
)
```

The easy one to mix up is the state pair: `BetaBrowserState` is imported from `anthropic.tools.browser`, while `BetaBrowserStateTabEntryParam`, which describes one tab inside it, is imported from `anthropic.types.beta`.